**Glossary: sign-in terms for the `ant` CLI**

These entries cover `ant`, the command-line tool for Claude Platform.

**Profile.** A named slot for a sign-in. It remembers the organization and workspace from its first sign-in and reuses them on later ones. To work somewhere else, either sign in under a new profile, or change the profile's organization or workspace and then sign in again.

**`$ANTHROPIC_CONFIG_DIR`.** The directory that holds sign-in data, with a different default on each operating system.

**`credentials/<profile>.json`.** The file in that directory that receives credentials whenever the profile signs in.

**`configs/<profile>.json`.** A second file, created only by the profile's first sign-in.

**`org:admin` scope.** The scope of an admin sign-in. It allows changes across the organization, whereas a usual sign-in is confined to one workspace. Signing in with it requires the admin role.

**`--admin`.** A flag of `ant auth login`. It keeps the scopes that a sign-in already requests and adds `org:admin` to them.

**`--scope "org:admin"`.** The substitute for `--admin` when the sign-in stops with `This organization doesn't allow signing in without an API key`. Its token manages the organization but can't call Claude.

**`ant auth print-credentials`.** With `--profile admin --access-token`, it outputs the `admin` profile's access token, getting a new one if the old one has expired.

**`ANTHROPIC_AUTH_TOKEN`.** The environment variable into which an admin session exports that token:

```bash
export ANTHROPIC_AUTH_TOKEN=$(ant auth print-credentials \
  --profile admin --access-token)
```

The token is short-lived, and the variable's copy is never renewed automatically.

**401.** The response that appears once the exported token stops working. Run the `export` command again. If 401s persist, repeat your original `ant auth login` command and export once more.